**Self-test: true or false on Claude thinking across products**

Decide on each statement before reading its answer. Two terms are needed. With *adaptive thinking*, Claude determines whether and how much to think. With *extended thinking*, which is deprecated, Claude thinks against a token budget.

**1. An app built on the OpenAI SDK can reach Claude through OpenAI SDK compatibility and set the thinking type to `"adaptive"`.**
False. That endpoint responds to `"adaptive"` with a 400 error. The value belongs to the Messages API's `thinking` field, where models such as Claude Sonnet 5.6 accept it.

**2. Every agent in Claude Managed Agents runs with adaptive thinking.**
False. Adaptive thinking is the rule, and Claude 4.5 models are the exception. For those models, Managed Agents uses extended thinking.

**3. A developer whose managed agent runs on a Claude 4.5 model can enlarge the thinking budget for a hard task.**
False. The budget in that case is fixed, and the developer has no way to change it. The `budget_tokens` field is part of a Messages API request with the `"enabled"` type.

**4. Logging each `agent.thinking` event from a Managed Agents session produces a record of progress but no transcript of Claude's reasoning.**
True. The event exists to signal progress, and it holds no thinking text, so a log of these events contains none either.

**5. On the Messages API, `"adaptive"` is the only way to get adaptive thinking from Claude Fable 5.2.**
False. Leaving out the `thinking` field gives the same result on Claude Fable 5.2, which returns a 400 error for `"disabled"` and for `"enabled"`.